# Worked example: three webhook endpoints during one key outage

Suppose an organization on the Claude API uses organization webhooks (beta), which are URLs where Anthropic sends events about the organization. Its default workspace has a customer-managed encryption key, and the key took effect in March. The organization has three endpoints:

- **Endpoint A** was created in January and never changed.
- **Endpoint B** was created in January and received an update in April.
- **Endpoint C** was created in May.

## Which key protects what

Values on an endpoint that predates the key remain under Anthropic's key until a request encrypts them, so A has nothing under the customer key. Any update encrypts `name` and `description`, so those two values on B moved in April. B's signing secret did not move, because only a create or a secret replacement encrypts it. C's create request encrypted all three values. No field reports any of this, so the team has to work it out from each endpoint's history.

## What happens when Anthropic can't use the key

One encrypted value is enough to make an endpoint depend on the key, so B and C both depend on it. Requests that need the key fail, usually with a `500`.

| Operation | Fails for |
| --- | --- |
| Deliveries, whatever the event type | B and C |
| Get, delete | B and C |
| List | The whole organization, since at least one endpoint depends on the key |
| Create, update, replace secret | Usually A, B and C, and any new endpoint |

## After the key works again

B and C stayed enabled throughout, so deliveries resume once Anthropic can use the key. The events that could not reach them were dropped and will never be sent. The team then catches up on missed events, for example by listing and validating its keys.